**Q: I'm new to MCP. My tools each have a name and a description. Is any other metadata required before I submit the connector to Anthropic's directory?**

Yes, tool annotations are required as well. Every tool in an MCP connector submitted to Anthropic's directory must include a `title` and the hint that applies to it:

- `readOnlyHint: true` for read-only tools
- `destructiveHint: true` for tools that modify or delete data

For example, a tool that only lists records gets a `title` and `readOnlyHint: true`. A tool that edits or removes a record gets a `title` and `destructiveHint: true`. Note that the destructive hint covers modifying data, not just deleting it. The rule applies to every tool your server exposes.